**I'm poking around the anthropics/claude-code repo on GitHub. Is there a ready-made command in there for getting my changes into a pull request?**

Yes. The GitHub repository anthropics/claude-code includes a Claude Code command file at `.claude/commands/commit-push-pr.md`. Claude Code is the agentic coding tool that runs in the terminal and handles tasks such as git workflows through natural language commands. The file opens with frontmatter, a block of metadata set between `---` lines, and the description field there states the command's purpose:

```
description: Commit, push, and open a PR
```

PR is short for pull request. Below the frontmatter, the file has two headed parts: "Context", which covers the current git state, and "Your task", which lists what Claude should do with the changes.